**I searched the advisor tool definition for `NUDGE_TURN` and found nothing. Where do I set it?**

In your own program. `NUDGE_TURN` is a constant in Anthropic's example Python agent loop for the advisor tool (beta), and it isn't sent to the API:

```python
NUDGE_TURN = 2  # inject before this assistant turn if no advisor call yet
```

It names the assistant turn before which your loop adds a reminder telling the executor (the model doing the task) to consult the advisor model, provided no advisor call has occurred so far. The default is 2. At that point the executor has typically oriented on the task but hasn't yet committed to an approach. Use a later value if your executor already calls the advisor reliably or your workload includes simple tasks.